**I use QuickBooks, PayPal, HubSpot and Slack. What would I type to get a weekly overview going?**

With the Claude for Small Business plugin installed and set up, describe the brief in plain language, naming each tool and what you want from it. A prompt along these lines starts the `/monday-brief` skill:

```
Build me a Monday morning brief in Slack every week. Use my QuickBooks cash position, incoming PayPal settlements, HubSpot pipeline movement and this week's calendar. Name the three things that need my attention today.
```

Claude reads the connected tools and writes a one-page brief with a ranked list of what to act on first. Put it on a schedule to have it ready each Monday morning.